**How to create and destroy the Zoom Video SDK object on Windows**

These steps follow the "Session Join Pattern" C++ example in the partner-built Zoom plugin, part of Anthropic's knowledge-work-plugins repository.

**Step 1: Include the headers.** The example uses three SDK headers and the namespace macro. The `<json/json.h>` header is optional and serves only to parse the config file.

```cpp
#include "zoom_video_sdk_api.h"
#include "zoom_video_sdk_interface.h"
#include "zoom_video_sdk_delegate_interface.h"

USING_ZOOM_VIDEO_SDK_NAMESPACE

IZoomVideoSDK* g_sdk = nullptr;
bool g_inSession = false;
```

**Step 2: Create the object and fill the parameters.** `CreateZoomVideoSDKObj()` returns an `IZoomVideoSDK*`, and the example stops if that pointer is null. The `ZoomVideoSDKInitParams` struct holds the domain, the logging settings and three raw data memory modes. Video, share and audio all use the heap mode.

```cpp
g_sdk = CreateZoomVideoSDKObj();

ZoomVideoSDKInitParams params;
params.domain = L"https://zoom.us";
params.enableLog = true;
params.logFilePrefix = L"zoom_video_sdk";
params.videoRawDataMemoryMode = ZoomVideoSDKRawDataMemoryModeHeap;
params.shareRawDataMemoryMode = ZoomVideoSDKRawDataMemoryModeHeap;
params.audioRawDataMemoryMode = ZoomVideoSDKRawDataMemoryModeHeap;
```

**Step 3: Initialize and check the result.** Call `g_sdk->initialize(params)` and compare the returned `ZoomVideoSDKErrors` value with `ZoomVideoSDKErrors_Success`. The example prints any other value and reports failure.

**Step 4: Tear down when finished.** The `Cleanup()` function leaves the session only when the `g_inSession` flag shows that one is still active. It then cleans up the SDK, destroys the object and clears the pointer.

```cpp
void Cleanup() {
    if (g_sdk) {
        if (g_inSession) {
            g_sdk->leaveSession(false);
        }
        g_sdk->cleanup();
        DestroyZoomVideoSDKObj();
        g_sdk = nullptr;
    }
}
```